**Who can ask Claude for a summary across a law firm**

A summary that spans a whole law firm is something authorized administrators can request through Claude. The route for that request is the connector for PointOne, a timekeeping and billing-compliance platform for law firms that appears in the Claude marketplace. Its listing names authorized administrators as the people who can ask for firm-wide summaries, while it describes creating, updating, and archiving time entries as actions users take on their own entries.